A game studio has dozens of Azure services in one Microsoft Entra tenant, but only the dialogue-generation worker should be able to call the Claude API. The developer needs to single out that worker's managed identity and is unsure which of several GUIDs goes where.

A federation rule in Workload Identity Federation decides which tokens can be exchanged by matching their claims. For a managed identity, it matches `oid`, the identity's object ID, and `tid`, the tenant ID:

```json
"match": {
  "audience": "<APP_ID>",
  "claims": {
    "oid": "9f8e7d6c-1a2b-3c4d-5e6f-...",
    "tid": "<TENANT_ID>"
  }
}
```

With v2.0 tokens, `audience` holds the client ID of the app registration that represents the Claude API audience in the tenant, shown here as the `<APP_ID>` GUID. The developer should decode a token from the worker and copy its `aud` value exactly.